**deal-debrief agent**

deal-debrief is one of the scheduled agents in the Commercial Counsel plugin from Anthropic's claude-for-legal repository. Its default cadence is weekly, on Monday. The agent checks recently signed agreements for playbook deviations, meaning departures from the team's stated contract positions, and prompts the attorney to log the context while memory is fresh.